**Q: I'm new to on-call work and have been reading the example out-of-memory runbook in Anthropic's claude-cookbooks repo. I assume you start by opening the Kubernetes manifest and looking at the memory setting. Is that right?**

No, opening the manifest is the second step. In `managed_agents/example_data/sre/runbooks/oom.md`, the sample out-of-memory (OOM) runbook for the Claude Managed Agents cookbooks, triage begins by establishing what caused the kill. The first step reads: "Confirm the kill is the kubelet OOM killer (exit 137) and not an application-level limit." So you first check that the container exited with code 137 because of the kubelet OOM killer, and rule out a memory limit set at the application level. After that, the runbook sends you to the deployment manifest to check the container's memory limit.